# Questions and answers: reading results from DestVI and resolVI

These answers describe the spatial transcriptomics workflows in the scvi-tools skill of Anthropic's bio-research plugin. DestVI is the skill's deconvolution method, and resolVI is its spatial model.

**Which libraries have to be imported first?**
Four Python libraries are listed as prerequisites: `scvi`, `scanpy as sc`, `squidpy as sq` and `numpy as np`. The `sq` alias is the one used in the plotting calls below.

**What does a trained DestVI model return?**
It returns cell type proportions for every spot. With the trained model named `spatial_model`, the call is `spatial_model.get_proportions()`.

**Where are the proportions kept?**
The skill loops over the cell types of the single-cell reference `adata_sc` and writes one column per type into `adata_spatial.obs`, named `prop_` followed by the cell type.

```python
proportions = spatial_model.get_proportions()
for ct in adata_sc.obs['cell_type'].unique():
    adata_spatial.obs[f'prop_{ct}'] = proportions[ct]
```

**What does a trained resolVI model return?**
It returns refined cell type predictions through `model.predict`, which the skill calls with `num_samples=3`.

**How does one choose between probabilities and labels?**
`soft=True` yields probabilities and `soft=False` yields labels. The labels are the version that the skill stores, in `adata.obs["resolvi_celltype"]`.

```python
cell_type_labels = model.predict(adata, num_samples=3, soft=False)
adata.obs["resolvi_celltype"] = cell_type_labels
```

**How are the results plotted?**
Both workflows use squidpy's `sq.pl.spatial_scatter`. For DestVI, the `color` argument receives a list of `prop_` column names. For resolVI, the call is `sq.pl.spatial_scatter(adata, color="resolvi_celltype")`.